An intern has collected fifteen years of press releases about a logistics company and cannot decide how to turn them into a readable story for investors. The report template in the initiating-coverage skill, from Anthropic's anthropics/financial-services repository, gives Company History four parts.

It opens with "The Early Days," a founding paragraph on who, when, why and the initial vision. A timeline of key milestones follows, one year per line:

```
[Year]: [Founding event, initial funding]
[Year]: [Product launch, key milestone]
[Year]: [Major partnership, funding round]
[Year]: [Geographic expansion, new product]
[Year]: [Recent achievement]
```

Third comes any major turning point or pivot, written only if applicable. The last part, headed "[Company Name] Today," describes the current position, recent developments and current strategy. The intern can sort each release into one of these four places.